Giving each bullet its own textbox causes alignment issues, which makes this PptxGenJS pattern the wrong one:

```javascript
// slide.addText('Headquarters: Austin', { x: 0.5, y: 1.0, bullet: true });
```

The correct approach passes `slide.addText` one array per section, each item becoming a bullet, and adds `paraSpaceAfter: 6` for spacing in points. An item looks like this:

```javascript
{ text: 'CEO: Elon Musk; CFO: Vaibhav Taneja', options: { bullet: { indent: 10 }, breakLine: true } }
```

That rule, along with a ban on paragraphs in body text, comes from fsi-strip-profile, Anthropic's company profile skill in anthropics/financial-services.